# How to enable a group chat in the iMessage plugin for Claude Code

Group chats are off by default in the iMessage channel plugin from `anthropics/claude-plugins-official`. Each one is opted in through the `groups` object of `~/.claude/channels/imessage/access.json`. While that object is empty, the assistant is DM-only.

**1. Set a mention pattern first.** iMessage has no structured @mentions, so a group that uses `requireMention` depends on `mentionPatterns`, an array of case-insensitive regexes that count as a mention. Without at least one pattern, no message will ever match.

```
/imessage:access set mentionPatterns '["^claude\\b", "@assistant"]'
```

**2. Find the chat GUID.** Entries in `groups` are keyed by this identifier, which has the form `iMessage;+;chat…`. Messages.app does not show it. It appears in the `chat_id` field of `chat_messages` tool output and in the server's stderr log when a group message is dropped.

**3. Add the group.** Quote the GUID, since its semicolons are shell metacharacters.

```
/imessage:access group add "iMessage;+;chat123456789012345678"
```

**4. Check the entry.** Each group holds two settings, `requireMention` and `allowFrom`:

```json
"groups": {
  "iMessage;+;chat123456789012345678": {
    "requireMention": true,
    "allowFrom": []
  }
}
```

With `"requireMention": true`, the default, the assistant responds only when a message matches `mentionPatterns`; the regex is the sole trigger. The empty `allowFrom` lets any member trigger the assistant, still subject to `requireMention`.

**5. Narrow the senders if needed.** Addresses listed in the group's `allowFrom` restrict triggering to those members. The `--allow` flag does this from the command:

```
/imessage:access group add "iMessage;+;chat123456789012345678" --allow +15551234567,friend@icloud.com
```